An insurance intake tool tells Claude to write fresh checking code for every submitted form, spending tokens each time on logic that never changes. The tool is an Agent Skill, a folder of `SKILL.md` instructions and supporting files used in a code execution environment.

For deterministic operations like this one, Skill authors should prefer a pre-written script: create `validate_form.py` once and bundle it, instead of asking Claude to generate validation code. Claude can run a utility script through bash without loading its full contents into the context window. Only what the script outputs consumes tokens, so a long validator that prints a short result costs just that result. Pre-made scripts are also more reliable than generated code and consistent across uses. The developer replaces the code-writing instruction with one telling Claude to run `validate_form.py` on each form.